Every year, sales director Owen sits down to write evaluations and finds he remembers only the last month. The deal a rep rescued in February and the presentation that went badly in May have faded. He wants somewhere to jot such moments down as they happen.

Private notes in the Windmill HR connector for Claude serve this purpose. The marketplace listing describes them as running notes about colleagues "that only you can see," ready when review season arrives. Since the notes build up over time, Owen can add an observation to Windmill through Claude whenever something worth remembering happens. The notes stay visible to him alone, and they are there for him when it is time to write reviews.